A user who asks whether a particular email address exists, or whether it can receive mail, is making a request that one skill in the Claude marketplace names in its description. The same description also covers requests to clean a mailing list, a file of contacts or sign-up addresses. These are stated occasions for using `mailprobe`, the skill that comes with the MailProbe email verification plugin.